An operations manager learns by doing. Watching slides about a new tool rarely sticks for him, and when he has tried things alone, he has stalled on setup with nobody to ask.

The Virtual Claude Workshop from Anthropic and Tenex sets aside 45 minutes for each attendee to build something real for their own role. The work is hands-on from the first minute. Attendees use Claude, Claude for Excel and PowerPoint, and connectors that span Google Workspace, Salesforce, Slack and Jira. For someone who tends to get stuck, the support matters: teams from both Anthropic and Tenex are on the call to unblock participants. If he hits a snag during the build, he can raise it with the people present rather than abandon the exercise.